A property-management company generates 20-page tenant handbooks with Claude Opus 5.5. To cut the wait, a developer splits each handbook into five parallel requests and stitches the pieces together, which leaves repeated paragraphs and an uneven tone.

Fast mode on Claude Platform addresses the wait more directly. It runs the same Claude model with a faster inference configuration and produces up to 2.5x the output tokens per second of standard speed. Intelligence and capabilities do not change, so the handbook can go back to being one request to Claude Opus 5.5.

Fast mode is opt-in: a Messages API request gets it by setting `speed: "fast"`. It carries premium pricing, so the company pays extra for the quicker output. The 2.5x figure is an upper bound, and it describes how quickly output is produced, not how soon the first token appears.